# Code review: a `PreSkillShellCommand` guard for Claude Code

The change below is meant to block injected commands, the shell commands that run while a skill loads. The author also proposed moving the hook into the skill's frontmatter.

```json
{
  "matcher": "Bash",
  "hooks": [
    { "type": "command", "command": "${CLAUDE_PROJECT_DIR}/.claude/hooks/block-rm.sh", "args": [], "async": true }
  ]
}
```

**Matcher.** `Bash` alone misses the other tool that runs injected commands. Use `Bash|PowerShell`.

**Async.** Remove it, because an async hook can't block. A blocking hook here is a non-async `command`, `http`, or `mcp_tool` hook. Don't switch to a `prompt` or `agent` hook: Claude Code can't run those on this event and blocks every command they match.

**Failure handling.** Add `onFailure: "block"` so that a failure or timeout in the hook stops the command.

**Location.** Keep it in a settings file (managed settings included) or a plugin. A skill's frontmatter hooks are absent for its injected commands on its first load in a session and on loads inside a subagent. For a forked skill, neither its frontmatter hooks nor those in its subagent's definition apply.

**Merge order.** Update to v2.1.332 or later first. An older version such as v2.1.331 starts each interactive terminal session with the dialog `Unknown hook event "PreSkillShellCommand" was ignored`.

Corrected `.claude/settings.json` for macOS and Linux, in exec form (Windows needs different `command` and `args` values):

```json
{
  "hooks": {
    "PreSkillShellCommand": [
      {
        "matcher": "Bash|PowerShell",
        "hooks": [
          { "type": "command", "command": "${CLAUDE_PROJECT_DIR}/.claude/hooks/block-rm.sh", "args": [], "onFailure": "block" }
        ]
      }
    ]
  }
}
```